**Q: What's the lesson format in Claude Academy's "Introduction to Evals"? And who is Meridian?**

"Introduction to Evals" has four main lessons, and each follows the same pattern. A short video comes first. After it, the lesson shows how Meridian built and ran an eval for one prompt. Meridian is a fictional engineering consultancy that serves as the worked example in all four main lessons, so it is not a real company you could look up. An eval, in the course's terms, is a test on your own cases that gives you a number to decide from, and the Meridian example shows one being built and run before you build yours.